**Q: How does "On demand" actually work in Claude? Do I have to tell it which connector to turn on each time?**

No, Claude does the finding. On demand is one of three modes in Claude's Tool access setting, which controls how connectors (connected services) are loaded into a conversation. With On demand selected, your connectors aren't loaded until Claude searches for the right one based on your request. It identifies the most relevant connectors and loads only those. The trade-off is that Claude may take an extra step to find the right connector before it can use it.